**Before I start the prebuilt worker for Claude Managed Agents on our build server, do my requests have to opt in to anything, or is it on by default?**

You have to opt in. Prebuilt self-hosted workers are a beta feature of Claude Managed Agents, so requests need this beta header:

```
managed-agents-2026-04-01
```

A self-hosted worker is the process you run that claims sessions from a work queue and handles their tool calls. A beta header is how the Claude API opens a feature that is not yet part of the standard API. Copy the value exactly, date included. The workers are in beta on every model, on both the Claude API and Claude Platform on AWS.